# Comparing Path Shapes Across Four Zoom Phone API Tags

The Phone reference in the Zoom plugin for Claude groups endpoints under tags. Four of them show how differently resources can be addressed.

| Tag | Operations | List and add | Single item |
|---|---|---|---|
| Alerts | 5 | `/phone/alert_settings` | `/phone/alert_settings/{alertSettingId}` |
| Auto Receptionists | 13 | `/phone/auto_receptionists` | `/phone/auto_receptionists/{autoReceptionistId}` |
| Audio Library | 6 | `/phone/users/{userId}/audios` | `/phone/audios/{audioId}` |
| Accounts | 4 | `/phone/outbound_caller_id/customized_numbers` | none listed |

Alerts and Auto Receptionists share one layout: GET and POST on the collection, then GET, PATCH and DELETE on the item. The alert list is a paging query. For auto receptionists, the delete operation (`deleteAutoReceptionist`) deletes a non-primary one.

Audio Library splits its paths. Items are listed and created beneath a user, but an existing item is read, updated or deleted at `/phone/audios/{audioId}`, with no user in the path. Creation has two forms: `AddAnAudio` (POST on the user's `audios` path) adds an item for text-to-speech conversion, and `AddAudioItem` (`POST /phone/users/{userId}/audios/batch`) adds audio items.

Accounts departs furthest from the pattern. The phone numbers for an account's customized outbound caller ID are listed, added and deleted with GET, POST and DELETE, all on the same collection path. Its fourth operation, `listZoomPhoneAccountSettings`, is `GET /phone/account_settings`, which lists the account's Zoom Phone settings.